Setting `additionalProperties` to `true`, or to anything besides `false`, earns a 400 error when the schema goes to Claude structured outputs. Each object needs the value `false`:

```json
{
  "type": "object",
  "properties": { "done": { "type": "boolean" } },
  "required": ["done"],
  "additionalProperties": false
}
```

The rest of the core vocabulary is available for JSON outputs and strict tools alike: the types null, boolean, number, integer, string, array, and object, plus `default`, `required`, `pattern`, and reusable definitions through `$ref`, `$defs`, and `definitions`. Claude 5.5 and earlier models have different rules in some places.